**Agent report first, user knowledge second, `unknown` last**

When a filing tracker is first built, missing dates are left marked `unknown` instead of being pulled from a cached reference, and the user is pointed to the registered agent or Secretary of State to confirm them. Ahead of that, Claude is told to request the registered agent's current compliance report, ranked as most authoritative, and failing that to note the filing type, due-date basis, last filed date and typical fee the user can supply. Anthropic's entity-compliance skill (claude-for-legal, corporate-legal plugin) applies this order to each domestic or foreign registration.